**Q: So I can try out a set of agents in Claude first and leave Claude Managed Agents for later? That's what I took from the Anthropic Japan BDR's story.**

A: That's right, and it is what Shahboz Ibragimov did. The business development representative wrote in October 2026 that he prototyped his whole fleet in Claude with three pieces. Each agent had a skill holding the instructions for one job. Each skill had a scheduled task, so he didn't need to run it manually. A shared folder on his laptop served as the knowledge base that every skill wrote its learnings into, namely the difference between what it drafted and what he sent, plus anything new it found. His suggestion is to start in Claude and move to Managed Agents once you have more agents than you can comfortably keep track of.